Priyanka's code-review agent gained a linter tool halfway through a session by way of `AddTools`. After the conversation was summarized to save space, the linter was no longer among the model's tools, and nothing in her logs flagged a problem.

She has met a rare case in the Anthropic Go SDK's tool runner, involving compaction (the `compact-2026-09-04` beta, which replaces history with a summary) and mid-conversation tool changes (the `inline-tools-2026-09-15` beta). A compaction response can come back without `tool_changes` even though the summarized messages added or removed tools. The model then goes back to the tools in `Params.Tools`, and the runner does not detect this.

If she needs the change restored, she repeats it after that compaction, a message whose `StopReason` is `compaction`:

```go
runner.AddTools(linterTool)
```

A tool that had been removed is handled the same way, with another `RemoveTools` call.